**For insurance quotes, I assumed a Claude chatbot would have to march every customer through one fixed questionnaire. Is that the intended design?**

No. In the car insurance example from Anthropic's customer support agent guide, the questioning is adaptive. Once the customer expresses interest in a quote, Claude asks a set of questions to determine the appropriate quote and adjusts those questions to the customer's responses.

After gathering the answers, Claude sends a request to use the quote generation API tool, along with the necessary information collected from the user. This step is tool use: Claude asks for the tool to be run and supplies the inputs, and the quote comes back in the tool's response.